A passing end-to-end test can say nothing about a broken component if its input is injected after that component in the pipeline, because the test only proves the route it travels. Confirming a fix therefore means finding out the check's entry point and then testing through the entry point that real traffic takes. This warning about results marked "verified" is one of the measurement traps in the checklist for `incident-investigate`, a skill in Anthropic's claude-tag-oncall plugin.